A footwear merchandiser carries one shoe in eight colors and fourteen sizes. She asks the integration team whether the shopping assistant can show all of those combinations as a single product.

The backends guide in Anthropic's commerce-agents repository advises against it. A family (a product with options) returns all its variants in one fenced result capped at `max_fenced_chars`, 12,000 characters by default, which holds up to about sixty variants. Anything past the cap is cut short with no error. A matrix larger than that should be served as one family per leading option. For her shoe, color leads: it becomes eight families of fourteen, each color its own family with fourteen size variants. Fourteen rows sit well under the roughly sixty that one result can carry.